Peec AI, a plugin for Claude, monitors and analyzes a brand's visibility across AI search engines, according to its Claude marketplace listing. The listing names three things that the plugin tracks: visibility, sentiment and share of voice. It also says that a brand can compare these to competitors, so Peec AI is presented as covering both a brand's own standing and a comparison with competing brands.